**Same prompt, same custom tools, but input tokens per request went up once I set `async_tools` on a Claude Managed Agents session. What's riding along?**

Two extra tool definitions. With async tools, part of the Claude Managed Agents beta, the agent makes its tool calls from short scripts that it writes while it keeps working. The server gives it two tools for this: one starts scripts and the other waits. Both definitions count toward the input tokens of each model request, so you pay for them on every request, not once per session.

Look at the number of requests too. Whenever a script produces output, the agent can read that output in a new model request, and that request carries the two definitions as well.